A market analytics team runs an agent that compiles a competitor report. One run kept going far longer than expected, and the developer now watches the spending by hand so that she can step in.

Claude Managed Agents (beta) provides a cap for this: `budget`, or `Budget` in the C# and Go SDKs. The recommendation is to set it on each session and each deployment, sized to what you expect a run to cost.

The amount is in cents, so "500" is $5, not $500. If her report normally costs a little under five dollars, "500" is a cap of about the right size. She can pair it with a webhook alert for when a session reaches its budget, which replaces the manual watching.